`environment.yaml` is the file from which the Managed Agents MCP server (TypeScript) quickstart's one required environment is created, a step done once. The command for it appears in that file and in `README.md`. The quickstart creates no agents itself, which is why the project has no `agents/` directory; it works with agents already in the workspace.